A platform engineer named Tomás is reading through an old monitoring script. It makes two read requests to the Claude API, one with an ID at the end of the URL and one without, and he needs to label each in his team's runbook.

Both belong to the organization MCP Tunnels endpoints of the Claude API, and the reference marks both as deprecated. The bare path is List Tunnels, and the path ending in an ID is Get Tunnel:

```
GET /v1/organizations/tunnels
GET /v1/organizations/tunnels/{tunnel_id}
```

The method is GET in each case, so the path is what separates them. `{tunnel_id}` is a placeholder for the identifier of a single tunnel, and only Get Tunnel includes it. Tomás writes "List Tunnels (deprecated)" beside the first request and "Get Tunnel (deprecated)" beside the second.